Priya is adding browser-based video calls to a tutoring website and wants one place that lists what her page can listen for while a call runs. The Zoom plugin, a partner-built Claude plugin in Anthropic's knowledge-work-plugins GitHub repository, has such a list. Its video-sdk skill includes an events reference for the Zoom Video SDK for Web, at `partner-built/zoom-plugin/skills/video-sdk/web/references/events-reference.md`.

The reference says when each event fires and what payload it carries. Among other groups, it covers command channel, live stream, far end camera control, subsession and whiteboard events. Every one of them is registered the same way, by passing the event name and a handler function to `client.on`:

```javascript
// Register
client.on('event-name', (payload) => { /* handle */ });

// Unregister
client.off('event-name', handler);
```

Priya replaces `'event-name'` with a real name such as `live-stream-status`.